"Not eligible" appears twice in the data handling terms for agent-written workflows, once for HIPAA and once for zero data retention (ZDR). The two entries differ in one respect. Self-hosted Managed Agents under Legacy ZDR is carved out of the ZDR entry, whereas the HIPAA entry lists no carve-out. These terms belong to dynamic workflows, the Claude Managed Agents beta feature that lets an agent write a program to run many agents and start runs of it.